**Q: I manage a small team and we all use AI separately. Does Anthropic have any training on getting AI to work with the whole group?**

Yes. Claude Academy has a course called "Building effective human-agent teams," and its lesson "Why multiplayer AI matters" addresses your situation. The lesson has two goals. The first is that you can explain how work changes when a team moves from single-player AI (each person using AI alone) to multiplayer AI (humans and AI agents working side by side with shared context). The second is that you can identify the specific team norms that help multiplayer agents support your team effectively. It follows a made-up group, the Lantern team, which is about to launch a health tracker app and has used AI in single-player mode so far.